**Combining standing instructions with a one-off note**

Dmitri writes automation scripts for a publishing house. He keeps a long set of standing instructions for Claude Code in a file, and for each run he wants to add a short line about that day's job without editing the file.

Claude Code 2.1.283 made this possible. The flags `--system-prompt` and `--append-system-prompt` each have a text form, where the words go on the command line, and a `-file` form, where they are read from a file. As of 2.1.283, each flag accepts its text form and its `-file` form together.

Order matters when both are given: the file's text comes first. Dmitri can therefore supply his standing instructions through the `-file` form and the day's note as text, and the note follows the file's contents.